A site reliability engineer has a colored status grid showing in a Claude Code terminal pane. New readings keep arriving, and she wants the colors to change without her hook rebuilding the whole pane each time.

Her grid is a `Raster`, the terminal-only element for colored cells, and the mods API can animate one that's already on screen through `$.ui.blit`. The call takes the pane's `id` as `requestId`, the `Raster`'s `key`, the same size as before, and the new cells:

```javascript
$.ui.blit({ requestId: 'heat', key: 'grid', columns: 3, rows: 2, cells: cellsOf(newRows) })
```

In her mod, the pane was opened with the `id` `heat`, the `Raster` has the key `grid` with three columns and two rows, and `cellsOf` is her own helper that packs rows into the base64 `cells` string. `$.ui.blit` repaints that single element, and her `ui.render` hook does not run again.